A DevOps engineer needs scan results to land where his colleagues already work, on a regular rhythm, without the same rejected alert being argued over again each month. The public beta of Anthropic's Claude Security added features for each of these needs. Scheduled scans let a team set a regular cadence for reviewing and acting on findings. A scan can be targeted at a particular directory within a repository. Findings can be dismissed with documented reasons, so that future reviewers can trust prior triage decisions. For existing tracking and audit systems, findings can be exported as CSV or Markdown. Scan results can also be sent to Slack, Jira, or other tools via webhooks, so he can route them to the team's channel or ticket tracker.